Performance and user experience were the two draws that led one software development company to go all-in on Claude once Claude 3.5 Sonnet was released. The company, Headstart, works with more than one AI model, yet Claude is its default for most coding tasks. This account comes from Anthropic's Claude Platform customer case study on Headstart, which quotes co-founder Nicole Hedley.